The Intuition Pumps workflow in the scientific-problem-selection skill of Anthropic's Bio-Research plugin includes a self-rating in Phase 1. The skill has Claude ask the user to score their current idea on two 1-5 scales. Likelihood of success runs from 1 (very risky) to 5 (highly feasible), and potential impact runs from 1 (incremental) to 5 (transformative). In Phase 2, the skill directs Claude to lead the user through the intuition pumps, its systematic ideation prompts, that are relevant to the answers given.